A solutions engineer at a consulting firm watched a conference talk about an agent that builds full-stack applications from GitHub issues, and she wants to see how its cloud setup was defined. The place to look is the `infrastructure` directory of the GitHub repository anthropics/riv2025-long-horizon-coding-agent-demo. It holds AWS CDK code (infrastructure defined as code) for deploying the demo's Claude Code Agent.

She should know the repository's status before copying anything. It was built for the AWS re:Invent 2025 demo, and it is now archived and no longer maintained: no updates, bug fixes or security patches will be made. Its README says to treat the code "as a starting point — not a production-ready template," and to review the IAM policies, the agent's command allowlist and the test-verification gates before deploying to an account with real workloads or data.